Sometimes a vulnerability report describes an attack that your deployment makes impossible, or flags a pattern your company has already accepted. In Claude Security, a beta capability on Enterprise plans, the cause is usually visible in how it starts: Claude derives each project's threat model from the code, which may not show those details. The remedy is to explain the error to Claude in the project's chat and request a threat model update, since that model guides flagging and severity.